**We use Claude Platform on AWS. Do I just send the usual bearer-token request to list telemetry destinations?**

The AWS request is built differently. For the beta List Telemetry Destinations endpoint on Claude Platform on AWS, you call a regional `aws-external-anthropic` host, sign the request with SigV4 using your AWS credentials, and add an `anthropic-workspace-id` header:

```bash
curl https://aws-external-anthropic.$AWS_REGION.api.aws/v1/organizations/telemetry_destinations \
    -H 'anthropic-version: 2026-10-21' \
    --aws-sigv4 "aws:amz:$AWS_REGION:aws-external-anthropic" \
    --user "$AWS_ACCESS_KEY_ID:$AWS_SECRET_ACCESS_KEY" \
    -H "x-amz-security-token: $AWS_SESSION_TOKEN" \
    -H "anthropic-workspace-id: $ANTHROPIC_AWS_WORKSPACE_ID"
```

`AWS_REGION` appears twice, in the hostname and in the `--aws-sigv4` string. The access key pair goes in `--user`, and the session token goes in `x-amz-security-token`. The path, `/v1/organizations/telemetry_destinations`, is the same as on `api.anthropic.com`.